The Sana from Workday listing in the Claude marketplace separates what its connector offers now from what it is designed for later. HR and finance self-service, it says, "are available today." Broader agent capabilities are described as something the connector is built to support over time, and the listing includes more specialized and multi-step work among them. It presents that broader work as a future direction and gives no date for it.